Claude Opus 5.5 and Claude Sonnet 5.5 both respond in a quiz-show rehearsal tool's AWS account, yet Amazon Bedrock refuses every request to `us.anthropic.claude-opus-5-6`. The model string is valid, and nobody has ever touched the account's storage settings.

Data retention is the thing to check. Claude Opus 5.6 is a Covered Model, which requires 30-day retention unless the customer qualifies for zero data retention. When retention is turned off and the account isn't confirmed for zero data retention, Bedrock rejects requests to this model.

There are two ways forward. To use the model now, open its card from AWS's Anthropic model cards and follow the instructions for turning on 30-day retention, after which prompts and responses are retained. A customer who needs zero data retention should leave the application on Claude Opus 5.5 until the AWS or Anthropic account team confirms the account.